**Parallel edits in a plain folder**

Grace, a technical writer, keeps her manuals in an ordinary folder with no version control. She plans to start two Claude Code background sessions with `claude --bg`: one to fix terminology and one to tighten introductions, both across the same chapters.

She should change the plan. In a git repository, Claude normally moves each background session into its own git worktree before editing, so parallel sessions write to separate places. Outside a git repository, with no `WorktreeCreate` hook configured, that step is skipped. Sessions write straight to the working directory and are not isolated from each other.

Parallel sessions that edit the same files are therefore something to avoid in Grace's folder. She can give each session a different set of chapters, or let the terminology task finish before she starts the second one.